What happens to $60 USD of unspent Claude API credits when a Claude Max subscriber moves down to Pro? The balance remains available in the linked Console organization until its expiry date, which the Console's Billing page shows under Promotional credits. No further monthly credits arrive after the Max plan ends. That is the rule for a downgrade to an ineligible plan, and it also governs canceled or refunded Max, Ultra, and Team plans.